The + > Design system menu in Claude doesn't list a design system created in standalone Claude Design at claude.ai/design until that system has been migrated. Migration is done from the Artifacts page. A design system holds your colors, type and components in one place so prototypes can use them. The steps are covered in the guide Migrate from standalone Claude Design.